# Recipe: a support report for one agent run (Claude Managed Agents, PHP SDK)

When a colleague asks what an agent did, three items make a useful report: the session ID, a trace link and the agent's version history. This recipe prints all three using the PHP SDK's `$client->beta` calls for Claude Managed Agents. It assumes that `$agent` and `$environment` already exist.

**Step 1: start the session.** Supply `agent:`, `environmentID:`, `asyncTools:` and `title:` as named arguments. The environment's ID goes to `environmentID:`, and `asyncTools:` is set to `['type' => 'enabled']`.

```php
$session = $client->beta->sessions->create(
    agent: ['type' => 'agent', 'id' => $agent->id, 'version' => $agent->version],
    environmentID: $environment->id,
    asyncTools: ['type' => 'enabled'],
    title: 'Support reproduction',
);
echo "Session ID: {$session->id}\n";
```

**Step 2: build the trace link.** The URL has two variable parts, the workspace and the session ID. Use `default` for the workspace if the API key is in the Default workspace, and the workspace ID in every other case.

```php
$workspace = 'default'; // or your workspace ID
echo "Trace: https://platform.claude.com/workspaces/{$workspace}/agents/sessions/{$session->id}\n";
```

**Step 3: print every version of the agent.** List the versions and iterate with `pagingEachItem()`, echoing the version and its update time.

```php
foreach ($client->beta->agents->versions->list($agent->id)->pagingEachItem() as $version) {
    echo "Version {$version->version}: {$version->updatedAt->format(DateTimeInterface::ATOM)}\n";
}
```

**Argument style.** Step 3 passes the agent ID by position, unlike the named arguments in step 1. The other lifecycle calls for an existing agent follow the same convention: `$client->beta->agents->update($agent->id, ...)` and `$client->beta->agents->archive($agent->id)` both expect the ID first.